**Q: My impression is that Anthropic only publishes short snippets and reference material, with nothing in depth about running a common Claude scenario in production. Am I missing something?**

You are missing the Claude Platform use case guides. These are in-depth production guides for building common use cases with Claude, and their overview page is at https://platform.claude.com/docs/en/about-claude/use-case-guides/overview. Begin at that overview to see whether your scenario is covered. The guides differ from the Claude Cookbook (https://platform.claude.com/cookbook), which holds replicable code samples and implementations. When the question is how to build a common use case with Claude for production, the use case guides are the resource written for it.